# Practice scenarios: match the setup step to the platform

These exercises cover Claude Managed Agents, which is in beta on every platform named here. A self-hosted sandbox runs the agent's bash and file tool calls on your infrastructure through a program called a worker. A cloud environment leaves the sandbox to Anthropic.

**Scenario 1.** Priya uses Amazon Bedrock and asks where her agent's built-in tools will run.

*Answer:* They run in her own AWS account or on her own machine. She should follow AWS's documentation to set that up.

**Scenario 2.** Tomás, on Claude Platform on AWS, wants an MCP tunnel so the agent can reach a private MCP server in front of an internal ticket system. He asks which environment type supports it.

*Answer:* Neither does on his platform. MCP tunnels are limited to the Claude API, and the same restriction rules them out on Claude Models on Google Cloud (Anthropic managed). On the Claude API, tunnels work with either environment type, but they are in research preview and require an access request.

**Scenario 3.** Mei is moving from a cloud environment to self-hosting on Claude Models on Google Cloud (Anthropic managed). Her plan reads: "Deploy the prebuilt worker, then give it an environment key."

*Answer:* Both steps are wrong for her platform. She does need a worker, which is new with the switch, but she has to write it herself. It authenticates with the platform's credentials and uses no environment key.

**Scenario 4.** Jonas self-hosts through the Claude API and asks where the worker's environment key comes from and who looks after it.

*Answer:* He generates it in the Claude Console. Storing it and rotating it are his responsibilities from then on.